An operations lead distributes a Claude Code deployment plugin with a setup note: turn on the vault plugin first, then paste in an API token. New hires skip steps.

The manifest, `.claude-plugin/plugin.json`, can express both requirements. `dependencies`, an array of strings or objects, names plugins that must be enabled for this one to work. `userConfig`, an object, defines values that Claude Code prompts the user for when the plugin is enabled.

```json
{
  "name": "deploy-tools",
  "dependencies": ["secrets-vault"],
  "userConfig": {
    "api_token": {
      "type": "string",
      "title": "API token",
      "description": "Token for the deployment API",
      "sensitive": true
    }
  }
}
```

If the plugin later provides message channels, they go in `channels`, an array of objects, each bound to one of the plugin's MCP servers. An unknown key inside a `userConfig` option or `channels` entry is an error, and the plugin doesn't load.